**Do I have to send Claude a picture of the screen after every click and keystroke?**

You don't. In Claude's computer use toolset (`computer_toolset_20260801`), just two member tools need an image in their `tool_result`: `screenshot` and `zoom`. For those, put an image block in the result's `content` array:

```json
[
  {
    "type": "image",
    "source": { "type": "base64", "media_type": "image/png", "data": "..." }
  }
]
```

The remaining members, such as `left_click` and `type`, are satisfied by a brief text acknowledgment:

```json
[{ "type": "text", "text": "OK" }]
```

One text result deserves real content: `cursor_position` should report the coordinates as text. Whichever form the content takes, the result block still needs its `tool_use_id` and `"toolset_name": "computer"`.